**Scope of the `user-profiles-billing-2026-10-01` beta header**

The `user-profiles-billing-2026-10-01` beta header belongs to Claude Platform linked billing, the beta feature that lets a customer's Claude organization pay for your app's Claude API usage. Its scope is narrow: every request that sends `billing_policy` needs it, and no other request does. When `billing_policy` arrives without it, the Claude API returns `400 invalid_request_error` with no error code. Adding the header to that request is the fix.